**Users sometimes leave our chat and come back much later. Will cache diagnostics still compare their new message against the last response?**

Possibly not. For each request that includes the `diagnostics` object, the Claude API stores a fingerprint (hashes and token-count estimates) keyed by the response `id`, and it looks that fingerprint up when you pass the `id` as `previous_message_id`. Fingerprints expire after a short period. If too much time has passed, no stored fingerprint exists and `cache_miss_reason` comes back with type `previous_message_not_found`.

That result is not evidence that your request changed. It means no comparison was produced. To get a useful answer, run diagnostic comparisons between closely spaced requests, such as consecutive turns sent shortly after each other, with the `diagnostics` object included on every turn.